Some customers approving an app for Linked billing (beta, Claude API) are never asked which organization to link. That happens with membership in a single Claude Platform organization, and a subscription-only organization adds nothing to the count. Members of several may be asked even when a single one can link, with the unlinkable organizations also listed. The step that appears or is skipped is the **Select an organization** screen.